**Q: I'm reading one of our Bedrock agents into Terraform with Anthropic's provider. Where do its memory tool settings show up?**

They appear under `tools.memory_toolset_20261030`. In the Anthropic Terraform provider (`anthropics/anthropic`, in public beta), the `anthropic_beta_bedrock_agent` data source reads a Managed Agents agent on Amazon Bedrock, and its `tools` list includes this memory toolset. The toolset has two attributes. `configs` is an Attributes List of per-tool entries, and `default_config` is a single Attributes object holding the resolved defaults. Both are read-only, so the data source reports them and you do not set them there. Because the provider is beta pre-release software, breaking changes may require updates to your configuration.